Once subagents have been folded into a main agent, someone has to own the parts. A split that keeps the consolidated agent healthy gives the system prompt and the shared eval to one small team, while skills belong to the domain team responsible for each. This recommendation comes from Anthropic's single agent loop kit, the GitHub repository anthropics/single-agent-loop-kit.